**Q: Coming from other chat APIs, I put a `role: "system"` entry first in the array out of habit. Can a system message sit anywhere in `messages` on the Claude API?**

No, and first position is explicitly ruled out: it cannot be `messages[0]`. Opening instructions belong in the top-level `system` parameter. On models that support mid-conversation system messages, a `role: "system"` entry has to satisfy two placement rules:

1. What precedes it must be a user message, or an `assistant` message ending in server-tool use.
2. It must be the last entry in `messages`, or be followed by an `assistant` turn.

A valid order in the TypeScript SDK looks like this:

```typescript
messages: [
  { role: "user", content: "How do I read a JSON file?" },
  { role: "system", content: "Terse mode enabled - keep responses under 40 words." },
],
```

Placing a user message directly after the system entry would break the second rule.